**The Claude in Chrome side panel**

The side panel of the Claude in Chrome extension runs as a Claude Cowork session on Pro, Max, Ultra, and Team plans. On Enterprise plans it does so only where an admin has enabled it. Because it is a Cowork session, the panel has the same interface as Cowork on the web and on desktop. Each conversation held there is saved to the user's history and can be reopened on that user's other devices.